Which API can consume an uploaded file when Claude is reached through Microsoft Foundry (hosted on Anthropic)? Only one is named for that platform, the Messages API, and it covers all models. No entry exists there for Managed Agents, where files are mounted in a session's sandbox. A developer on this platform who wants to upload a report once and ask several questions about it would cite the report's `file_id` in Messages requests. The upload and the ID both come from Anthropic's Files API.